An IT coordinator at a nonprofit manages the staff's Claude Team plan. A vendor's product offers to charge its Claude usage to the customer's own Anthropic account, and she wonders whether the plan she already pays for can serve as that account.

It can't. The vendor's option is Anthropic's linked billing, a beta feature for paying for Claude usage in a partner's product, and it requires a Claude Platform organization that is billed directly by Anthropic. Claude subscription plans can't use linked billing, and that covers Pro, Max, Ultra, Team, and Enterprise. Organizations billed through a cloud provider can't use it either. To link the product, the nonprofit would need a Claude Platform organization that Anthropic bills directly, and a member with the Admin or Billing role would approve the link.